**Q: I've opened a folder in the Code tab of the Claude desktop app and I'm staring at an empty box. What's a "session," and is there special syntax I need to learn?**

A session is a conversation with Claude about your code. To begin one, type what you want Claude Code to do in ordinary language. Any of these works as a first request:

- `Find a TODO comment and fix it`
- `Add tests for the main function`
- `Create a CLAUDE.md with instructions for this codebase`

For your first try, use a small project that you know well, which is the fastest way to see what Claude Code can do. Also check the permission mode under the prompt box to see whether Claude waits for your approval.